Four people on a mobile team use Claude Code in four ways, and their lead wonders whether a custom side panel she built will appear for everyone. The panel is drawn by a mod, a plugin whose hooks (event handlers) run inside Claude Code.

For the teammate running `claude` in a terminal, the hooks run and the drawing shows. That includes an editor's integrated terminal and the JetBrains plugin. In the Code tab of the Claude Desktop app, outside WSL and SSH sessions, hooks run and drawings show, except elements marked terminal-only. In the VS Code extension's chat panel, hooks run and drawings show, subject to extension version requirements and limits.

Mods are on by default. Terminal users need Claude Code v2.1.287 or later, which `claude --version` reports. The Desktop app's own copy supports mods from v2.1.286, shown by `/status` in a local Code tab session.